**OAuth sign-in through a tunnel: which authorization servers need it**

OAuth sign-in through a tunnel relies on giving the authorization server its own route on a Claude Enterprise MCP tunnel. Either of two conditions makes that route necessary: the authorization server is inside your network, or its source-IP allowlist blocks Anthropic. When one of them holds and the authorization server has no route so far, the standard steps for adding a custom connector in claude.ai are not used. Setting up OAuth sign-in replaces them.